**We're assessing a résumé screening tool. Am I right that just writing "Bias" in the risk table falls short in claude-for-legal's AI impact assessment skill?**

Yes. The aia-generation skill in the ai-governance-legal plugin of Anthropic's claude-for-legal repository marks "Bias" as a bad risk entry because it is too vague. Its illustrative improvement happens to concern hiring: "Résumé scoring model trained on historical hires; if historical cohort was demographically homogeneous, underrepresented candidates may be systematically scored lower". The better entry identifies the training data, states the condition under which harm would arise (a homogeneous historical cohort), and says who would be affected and how. It is an example of the required specificity, and your own entry would need to reflect your tool's actual design.